Deciding what reaches a Slack channel after Claude has drawn on someone's personal calendar, drive or CRM accounts is left to the person who made the request. One setting has that person review every response before posting. The other, auto mode, posts responses itself but holds back whatever its sensitive-content check flags until the person reviews it. This choice is part of the personal connectors feature in Claude Tag (beta), announced by Anthropic on September 24, 2026.